**An allowlist for extra-long batch jobs**

A simulation studio generates huge dialogue trees for a role-playing game, and its job scheduler lets writers choose among several Claude models. The developer needs a check that offers the "very long result" option only for models known to support it.

That option is the `output-300k-2026-03-24` beta header, which allows up to 300k output tokens on the Message Batches API. The models listed as supporting it are:

- Claude Opus 5.5, Opus 5, Opus 4.8, Opus 4.7, and Opus 4.6
- Claude Sonnet 5.5, Sonnet 5, and Sonnet 4.6
- Claude Haiku 5.5

The allowlist should name exact versions and not whole families: Claude Sonnet 5.6, Claude Opus 5.6, and Claude Fable 5.2 are absent from that list. The feature is in beta and applies to batches; Claude Sonnet 5's synchronous Messages API limit is 128K tokens.